**Q: We ran a Claude batch job and assumed we could pull the output whenever we liked. Do the results stay around permanently? If not, when does the clock start?**

They aren't kept permanently. Results from the Claude Message Batches API are available for 29 days, and that window is counted from the creation of the batch. People often assume it begins when processing finishes, but the starting point is the moment the batch was created. A batch that takes the maximum 24 hours to process has therefore used up one of its 29 days by the time it ends. Fetch the output within the window, for instance with `client.messages.batches.results(messageBatch.id)` in the TypeScript SDK, and save whatever you want to keep longer in your own storage.